**An eval case that used to pass went red after my change to the agent. Am I right that it might be the case that's wrong and not my code?**

It might be. According to the commerce-evals skill in the commerce-builder plugin (GitHub repository anthropics/commerce-agents), a case that fails after a change means one of two things: either the change broke the behavior, or the case encoded a stale behavior. You have to work out which one applies. If the change broke the shopping or merchant agent's behavior, fix the change; if the case was pinning an outdated behavior, fix the case. The skill also asks you to say in the commit which of the two it was.